Windsor.ai for Social Ads, the paid social advertising plugin made by Windsor.ai, appears in the Claude marketplace under two categories, Marketing and APIs. Its developer tier is Verified. In the marketplace, that tier marks plugins that come from developers whose identity Anthropic has verified, so the label is a statement about who the developer is.